For diagnosing problems, the Claude connector observability dashboard shows a connector's health score, error rates and latency at a glance. It also gives per-tool error breakdowns, so that the owner can pinpoint what is failing. Anthropic launched the dashboard in public beta on June 8, 2026, and it covers connectors published in Claude's directory, which are built on the Model Context Protocol (MCP).